An Amazon Bedrock API key has to be replaced when you migrate to Claude Platform on AWS. Get a new key for that platform and grant the IAM permissions needed to use it. IAM policies and SigV4 signing code need edits as well, because the Bedrock names `bedrock` and `bedrock-mantle` no longer apply. Along with two STS actions, the service name and action namespace to use is `aws-external-anthropic`.